The `assertion` parameter holds the grant when Anthropic requests a token with a Claude Managed Agents workload authorization grant (a short-lived agent JWT, beta, by request). The request is a form-encoded POST with no client ID or secret, shown here with line breaks for readability:

```http
POST /token HTTP/1.1
Host: auth.example.com
Content-Type: application/x-www-form-urlencoded

grant_type=urn%3Aietf%3Aparams%3Aoauth%3Agrant-type%3Ajwt-bearer
&assertion=eyJhbGciOiJFUzI1NiIs...
&resource=https%3A%2F%2Fmcp.example.com%2Fmcp
&scope=tickets%3Aread
```

`resource` repeats the value from your protected resource metadata. `scope` might be absent.